**`artifactsEnabled` and the import of designs and slide decks**

`artifactsEnabled` must be `true` for Claude Desktop on third-party (3P) to import designs and slide decks from another device's export file, after the user confirms that the file is their own. Users find the imported items under **Artifacts**. While tasks are turned off, designs and decks are imported only if Chat is on or users can run Code sessions on the device. Setting `artifactsDesignEnabled` to `false` keeps designs out, and setting `artifactsSlidesEnabled` to `false` keeps decks out. Leaving out either key doesn't keep them out.